"A small delay breaks the feeling of a real conversation," Sendbird engineer Clara Park told Anthropic while laying out where Delight.ai was heading. For that reason she treated latency as the product itself in this area, going beyond its role as a metric. The area she meant was voice, which she listed alongside Zero-Touch Improvement and memory as a direction for Delight.ai's AI agents for customer support.